Saved query results are the first thing cut from an exported Claude Data dashboard, followed by saved rows. For a Claude Motion film, the media file list goes first, and code and editors' changes go next. Cutting happens at 30 MiB, at roughly 10,000 records or when a time limit passes; those thresholds can change, and the status stays `200`. The file affected is `files/_data.jsonl` in the ZIP from the Compliance API's Download Code Artifact Content endpoint, named `files/_data.partial.jsonl` if records may be missing.